Late in a sprint, a contractor's script that posts to Zoom chat on behalf of an event coordinator keeps getting rejected, and Zoom's reply says "invalid access token". She wonders where to look first.

The partner-built Zoom plugin in Anthropic's knowledge-work-plugins repository covers this in its team-chat skill. Calls to Zoom's Team Chat API require a user token with the right scopes, which are the permissions attached to the token. According to the skill, "invalid access token" errors are almost always caused by missing scopes or the wrong app type.

That gives her two checks. She confirms that the token carries the scopes the call needs; the typical ones are `chat_message:write` and, for listing channels, `chat_channel:read`. She also confirms that the app type is right, since the Team Chat API uses User OAuth (authorization code).